SDK documentation, SDK hints and SDK issues each have named tools when Claude works with the Affinity by Canva desktop app. Documentation is covered by `list_sdk_documentation` and `read_sdk_documentation_topic`, hints by `search_sdk_hints` and `add_sdk_hint`, and issues by `report_sdk_issue`. These five SDK-related tools are part of the eleven that the Claude marketplace lists for the Affinity MCP server.